**Columns for the eval hill-climb status table? And does baseline get a row?**

Baseline gets a row as round 0, and each later round of changes to your Claude app adds one more. There are nine columns: round, change (one line), test, train, s/turn (seconds per turn), out toks (output tokens), tool calls, `$/run` and spend. Under the table goes a line naming the best round so far and the next change to try.

```markdown
| round | change (one line) | test | train | s/turn | out toks | tool calls | $/run | spend |
|-------|-------------------|------|-------|--------|----------|------------|-------|-------|
| 0     | baseline          | 0.62 | 0.60  | 19.8   | 480      | 3.1        | $2.60 | 2.60  |
| 1     | when-to-search rule | 0.70 | 0.73 | 19.5  | 492 (1.0×) | 4.2 (1.4×) (up) | $2.97 (1.1×) | 9.70 |

Best so far: round 1 (test 0.70). Next: combine round-1 rule with `effort=medium` and re-check latency.
```